A museum's exhibition budgeting app has a form where curators enter a claude.ai project ID to link it to a funding code. The form accepts only IDs that begin with `claude_proj_`, and a curator holding a `chan_` ID keeps getting turned away.

The validation is too narrow. The app sets project tags, labels that group Claude Enterprise usage and cost, through the Admin API (beta, for eligible Claude Enterprise organizations). Its endpoints accept classic projects, which bundle chats and have `claude_proj_` IDs, and projects in the new projects experience, which have `chan_` IDs. Either ID goes in the same position in Python:

```python
client = anthropic.Anthropic()

project_tags = client.beta.organization.apps.projects.tags.update(
    project_id,  # starts with claude_proj_ or chan_
    tags={"cost_code": "CC-4410"},
)
```

A valid prefix doesn't guarantee success. Some projects, such as those protected with trusted devices, return `404`.